Weekly analyses from a fitness chain's reporting assistant come back shaped differently each time. The developer has been pasting a layout reminder into every request to Claude.

That layout can live in an Agent Skill, a `SKILL.md` file of instructions that Claude loads when relevant. The technique is the template pattern: the Skill provides a template for the output format, for example a title, an executive summary, key findings and recommendations.

The author then matches the level of strictness to the need. For strict requirements, such as API responses or data formats, the template is introduced with "ALWAYS use this exact template structure:". When adaptation is useful, it is introduced as "a sensible default format, but use your best judgment based on the analysis." If the chain's reports must look identical every week, the strict wording fits. If topics vary and sections should flex, the flexible wording does.